A property-management startup built a TypeScript assistant that can email tenants, and the landlord gets a "Deny" button. In testing, the emails went out anyway. The agent runs on the tool runner in the Claude API's TypeScript SDK, a beta helper that calls the API, executes tool functions and feeds results back to Claude. On denial, the code pushed only Claude's message into the runner.

That is an incomplete take-over. Taking over from the loop means sending the assistant message and the tool results yourself:

```typescript
runner.pushMessages(
  { role: "assistant", content: message.content },
  { role: "user", content: toolResults }
);
```

Here `message` is the assistant message that the runner yielded, and `toolResults` must hold a `tool_result` for every call in it. Then the function does not run. With only the assistant turn pushed, the tools still run. For approval flows in general, a manual loop is the recommended design.